When an operator has a credential to give to a self-hosted Claude Managed Agents server, the YAML configuration is the wrong place for it. The credential should arrive as an environment variable, or the server can use the identity that the cloud has attached to its host. Ordinary settings follow the other path and are read from one YAML document, known as the settings file, which holds no credentials at all.